Automatic caching is a Messages API feature launched on February 19, 2026 on the Claude API and Microsoft Foundry. A developer enables it by adding a single `cache_control` field to the request body. The system then caches the last cacheable block and moves the cache point forward as the conversation grows, so breakpoints need no manual management. It works alongside existing block-level cache control for fine-grained optimization.